**Is `ant apply` create-only? I assumed that changing a Claude Managed Agents definition needed a separate update command.**

The same command does both. It asks, then creates the resources, and you run it again after any edit to update them.

```sh
ant apply --dry-run -v agents/triage.md environments/triage.yaml   # full plan, every field; changes nothing
ant apply agents/triage.md environments/triage.yaml                # asks, then creates or updates
```

Without a terminal, as in a coding agent's shell, the second command prints the plan and exits. It applies only with `--yes`. That flag stands for the user's approval of the plan, so a coding agent should show the dry-run output and add `--yes` only after the user says to go ahead. It should never add `--force` or `--prune` on its own. This flow needs `ant` 2.18.0 or later.